**What `disable_parallel_tool_use` costs and buys**

`disable_parallel_tool_use`, when `true` inside `tool_choice`, caps each assistant turn at one member call of Claude's browser use tool (`browser_toolset_20260801`), a member being an action such as `navigate` or `left_click`. The setting suits an application whose browser automation can run only a single call for each round trip to the Messages API. Its price is more round trips, since calls that could have shared a turn arrive separately.